A name used in Zoom Rivet code is not guaranteed to stay the same from one version to the next, because SDK and API names can drift by version. For that reason, names should be checked against the changelog and TypeDoc before an integration is released. This caution appears near the top of the Rivet SDK 5-Minute Preflight Runbook, the `@zoom/rivet` checklist in the partner-built Zoom plugin of Anthropic's `anthropics/knowledge-work-plugins` repository.